`limited` and `unrestricted` sit at opposite starting points for egress, the outbound traffic of containers created from a Claude Managed Agents environment. `limited` denies by default, and access is opted into through `allowed_hosts`, `allow_package_managers` or `allow_mcp_servers`. `unrestricted` grants full egress with one exception: a general safety blocklist still applies. An environment's `networking` block names one of these two policies in its `type` field.